**A gateway that refuses a beta value from Claude Code**

Messages can fail in a third-party (3P) deployment of Claude Desktop when the gateway rejects a beta value that Claude Code sends along with newer models. The workaround is `toolSearchEnabled` set to `false`. That key turns off tool search, and since v19.28495.1 of 2026-12-15 it also omits the value. The same release was the one that started sending it. The value to look for is `per-turn-control-2026-07-01`.